**Q: Our On-Call Kit shadow period has run two weeks, so it's automatically over now, correct?**

No. Anthropic's On-Call Kit ends the shadow period on evidence rather than the calendar. During shadowing, diagnoses post to a review channel and are graded daily while humans respond as normal. The canonical exit bar in `eval/replay.md`, which other files defer to, is a run of consecutive diagnoses judged helpful by the humans who handled those incidents (the template placeholder is `≥{{10}}`), with zero 🚫 Harmful grades at any point. Two weeks is the maximum before a mandatory review, where the team extends, fixes or abandons. A quiet channel that produced only a handful of alerts extends instead of promoting on a tiny sample.